Tomasz, who owns a small IT support shop, has been burned by exported spreadsheets in which numbers were stored as text and the column names vanished as soon as he scrolled. He wants a list of potential clients he can work down from best to worst.

The lead-finder skill in Anthropic's Small Business plugin covers this in its output template for the XLSX prospect list. Each company carries a Fit score, a Signal score and a Reachability score, each running from 0 to 10, with a Total score beside them. The template then gives Claude three formatting instructions: "Freeze the header row. Sort by total score descending. Format scores as numbers, not text."

For Tomasz, the headings stay visible while he scrolls, the company with the highest total sits at the top, and the score cells hold numeric values.